Typing `localhost`, an IPv6 address, or a private or internal IP address as the host of an Inference hooks endpoint URL is one mistake. Using a hostname that resolves to that kind of address is another, and Claude Enterprise logs them separately. The resolving hostname appears as `DlpWebhookTransportError` and leaves the circuit breaker, which halts enforcement, untouched. The literal address adds to the breaker's count outside shadow mode (the non-blocking mode in which errors aren't counted), and its error name is `DlpWebhookDisallowedAddressError`.